A corporate development manager wants one picture of where the players in her market stand, and she keeps defaulting to a four-quadrant grid without knowing whether it suits her data.

Step 5 of the competitive-analysis skill in Anthropic's anthropics/financial-services repository matches each positioning visualization to a situation. A 2×2 matrix fits when two competitive factors dominate. A radar or spider chart serves a multi-factor comparison. A tier diagram suits competitors that cluster naturally into strategic groups. A value chain map is for vertical industries, and an ecosystem map is for platform markets. If many factors matter in her market, the radar chart is the match. If two factors do dominate, the grid stays, and the skill's `references/frameworks.md` file lists 2×2 axis pairs by industry to help choose the axes.